The `bedrock` path in the Claude Office add-in's direct cloud setup makes the add-in call AWS Bedrock directly rather than Anthropic's API. Provisioning for it consists of an IAM OIDC provider plus a role. The setup wizard in Anthropic's `claude-for-msft-365-install` plugin lists two manifest keys for this path, one for the role's ARN and one for the AWS region:

```
aws_role_arn
aws_region
```